Claude in Chrome, the browser extension that lets Claude read, click, and navigate websites, sends its chat traffic through the existing Claude endpoints: `claude.ai`, `api.anthropic.com`, and `platform.claude.com`. For a Team or Enterprise organization, this means that any network controls already set on those three endpoints apply to the extension too. Chat traffic is not its only connection; it also uses a bridge endpoint and standard telemetry services.